Priya is writing a desktop MCP client that talks to a remote project-tracking server over HTTP. Her login flow works, so to save time she appends the token to the address as `?token=...` and sends it only with the first call.

MCP authorization, which follows OAuth 2.1, handles this differently. After Priya's client exchanges the authorization code, the authorization server's token endpoint returns JSON like this:

```json
{
  "access_token": "eyJhbGciOiJSUzI1NiIs...",
  "token_type": "Bearer",
  "expires_in": 3600,
  "scope": "mcp:tools"
}
```

Her client takes the `access_token` value and puts it in the `Authorization` header:

```http
Authorization: Bearer eyJhbGciOiJSUzI1NiIs...
```

The header goes on every HTTP request to the MCP server, not just the first one. The token never belongs in the URL, so Priya removes the query parameter and adds the header in the code that builds each request.